The Claude Security plugin for Claude Code places suggested patches in the `patches/` folder of the scan's report directory. The folder holds one `F<n>.patch` file per finding, an index, and a short note beside each patch that explains the change and how to apply it. The command for applying a patch has this form, where `<ts>` is the report's timestamp:

```
git apply CLAUDE-SECURITY-<ts>/patches/F<n>.patch
```